Moving instructions out of the first user message of a running Claude API conversation counts as an edit, just like refreshing a session date or environment summary in it. Either way, replayed `thinking` blocks fail the preserved-thinking prefix check. Leave the original context frozen and append a message explaining what has changed, unless the content is a file or stored memory the user would not expect Claude to trust, which belongs solely in a `tool_result` block. The pattern is `first_message_rewritten`, frequently with `system` in `sections`, and `prefix_diff.py` prints `messages[0] (user) content[j] changed at char N`.